A new analyst on an IT team keeps seeing the word "local" in endpoint paths while reading Anthropic's Compliance API reference. She wonders whether it means a test environment, a regional server, or something else, and she needs the answer before she writes her team's internal notes.

In the Compliance API, "local" refers to where the session ran. A local session is "a session that a user ran on their own computer in a Claude app while signed in with their organization account." Three things make up the definition: the user's own computer, a Claude app, and a sign-in with the organization account.

Two response objects carry this same description. They are `LocalRetrieveResponse` and `LocalListResponse`, so she can write one definition in her notes and apply it to both.